**Q: Section 2.2 Background in the clinical-trial-protocol skill's FDA template is just a literature review, right?**

No, literature is one of five items. The FDA clinical protocol template in Anthropic's anthropics/healthcare repository asks Section 2.2 Background to include:

- a summary of nonclinical in vitro or in vivo findings with potential clinical significance
- a summary of relevant clinical research and any history of human use or exposure to the study intervention, including use in other countries and clinical pharmacology studies
- important literature and data, with citations listed in Section 11, References
- the applicable clinical, epidemiological or public health context
- the importance of the trial and any relevant treatment issues or controversies